The add-group-member request of the Claude Enterprise Admin API, `POST /v1/organizations/rbac_groups/{rbac_group_id}/members`, fails in these situations:

| Situation | Status |
| --- | --- |
| The user is not a member of any of the enterprise's organizations | 404 |
| The user is in the group already | 400 |
| The group has `source_type: "scim"` | 400 |

A `scim` group is provisioned by your identity provider, which is where its membership is managed. The same conditions apply to `client.beta.organization.rbac_groups.members.add` in the Python SDK.